The terminy skill of the Lawtern plugin for Claude performs legal calculations using Lawtern's calculators. It computes the end of civil and procedural deadlines, including where e-Doręczenia, PUE ZUS or the information portal (portal informacyjny) are involved. It also calculates limitation periods, statutory interest and interest for delay. According to the marketplace listing, Lawtern's answers are informational and do not constitute legal advice.